Blank cells in a Slack configuration report worry a developer at a plant nursery chain. Two of Claude's settings come back as `null`, and he suspects that his request dropped data. A third shows a guest policy that nobody remembers choosing.

The report comes from the Claude Tag API, a beta for Claude Enterprise organizations only. His response matches this excerpt of the example channel read with `include_inherited` set to `true`:

```json
{
  "settings": {
    "environment_id": null,
    "guest_policy": { "type": "restrict" },
    "reply_mode": null
  },
  "sources": {
    "environment_id": { "type": "default" },
    "guest_policy": { "type": "default" },
    "reply_mode": { "type": "default" }
  }
}
```

Nothing is missing. A source of `{ "type": "default" }` means that the channel, the workspace and the organization-wide Slack defaults all leave the setting unset, so the built-in value shows. In this example that is `null` for `environment_id` and `reply_mode`, and `{ "type": "restrict" }` for `guest_policy`.